**Q: Project's over. If Terraform destroys the `anthropic_workspace` resource, do the API keys created in that workspace survive?**

They don't. In the Anthropic Terraform provider, destroying an `anthropic_workspace` archives the workspace and its Developer API keys together, and the archiving is permanent. Check what still depends on those keys before you run `terraform destroy`.

Service accounts follow the same pattern: destroying an `anthropic_service_account` permanently archives both the account and its service account keys.

One thing can stand in the way. Some of the provider's resources have deletion protection, which is on by default. While it's on for a resource, `terraform destroy` stops with an error instead of archiving or deleting it.